Building a tutoring app, Ines wants to read Claude's answer to one question, stop there, and then prompt the student again. Her first attempt reads every message and uses `break` when she thinks the answer is over. `ClaudeSDKClient` in the Claude Agent SDK for Python has two readers, and one already stops where she needs.

`receive_messages()` is an async iterator over all messages from Claude. `receive_response()` yields messages only until a `ResultMessage` arrives, includes that message, and then ends. Switching also removes her `break`, which is worth doing because exiting a message loop early that way can cause asyncio cleanup issues.

```python
import asyncio
from claude_agent_sdk import ClaudeSDKClient


async def main():
    async with ClaudeSDKClient() as client:
        await client.query("Explain how fractions are added")
        async for message in client.receive_response():
            print(message)  # the last item is the ResultMessage


asyncio.run(main())
```